Rosa runs marketing for a small coffee roaster. For a seasonal launch she needs a clickable page that shows the new blends and a short deck for the wholesale buyers' meeting, and she has no designer free this week.

These are two jobs for two Anthropic tools. Claude Design handles the clickable page: a team uses it to create on-brand designs, prototypes, and interactive microsites by talking with Claude, so Rosa describes what she wants in conversation. The buyers' deck belongs in Claude Slides, because presentations now have their own tool. Claude Design works best once a design system is set up for the organization, meaning its brand, typography, color palette, and component patterns. Without one, Rosa's page would be functional but generic.